**Is there a way to hook CB Insights up to Claude?**

Yes. CB Insights has a listing in the Claude plugin marketplace, at claude.com/marketplace/plugins/cb-insights, and that page carries an "Add to Claude" link for adding it. The listing's tagline is "Predictive intelligence on private companies," which names its subject: data and analysis on private companies. The listing presents the plugin as a way to use Claude as a private markets research agent powered by CB Insights' predictive intelligence, and it names 15 tools that the plugin provides.